**Friendly explanations that drag the score down**

Lucía is prototyping a helper for her agency's web developers with the Claude API. Her prompt simply says "solve this task." Several responses contain good code surrounded by a sentence of introduction and notes, so her syntax check, which tries to parse the whole response, gives them 0.

Under code-based grading, the Format criterion expects only the requested code type without explanations, and the Valid Syntax criterion expects the output to parse. To get better results, she makes the prompt's instructions more specific about the expected output format by adding these lines:

```
* Respond only with Python, JSON, or a plain Regex
* Do not add any comments or commentary or explanation
```

The first line limits the response to the three code types her validators handle. The second rules out the extra text. Lucía then reruns the evaluation and compares the new score with the old one.